**The `init` system message in the Claude Agent SDK**

`init` is the subtype of a `system` message that Claude Code emits at the start of each Agent SDK query. Among its contents is the connection status of every MCP (Model Context Protocol) server. The `status` field takes one of five values: `"pending"`, `"connected"`, `"failed"`, `"needs-auth"` or `"disabled"`. In TypeScript the list is read like this:

```typescript
if (message.type === "system" && message.subtype === "init") {
  console.log("MCP servers:", message.mcp_servers);
}
```

A `"pending"` value is not a failure on its own.